**Q: I put a README.md in every project out of habit, and I assume my Claude skill folder should have one too. Am I right?**

No. Anthropic's "The Complete Guide to Building Skills for Claude" says not to include a README.md inside the skill folder. All of a skill's documentation belongs either in SKILL.md, the required main file, or in the optional references/ directory.

Your habit still has a place if you distribute the skill via GitHub. In that case the guide says you'll want a README for human users at the repository level, which is separate from the skill folder itself.